**I like descriptive names, so I was going to label a hillclimb metric "Answer follows formatting rules". Any downside? And what shows up if I skip the label?**

The downside is that it won't fit. The legend in a hillclimb `report.html` has limited width and cuts long labels off with an ellipsis, so keep `label` to 14 characters or fewer. "Formatting" has 10 and fits.

When a `Metric` in the `hillclimb/v2` `state.json` has no `label`, it defaults to the metric's `id`. A long `id` then becomes a long label, which is a good reason to set a short one:

```json
{ "id": "follows_formatting_rules", "label": "Formatting", "kind": "binary" }
```